Published key fingerprints, a table from Anthropic, is the authority on signing keys for the Access Transparency transparency log (beta). The verifier key set fetched from the Compliance API only supplies candidates. For each served key, base64-decode `public_key` and take its SHA-256 to compute the fingerprint yourself. Keep the key only when you support its algorithm and that fingerprint is listed in the table. The key's dates also come from the table, and the table determines which keys are required whatever the served key set contains.